Claude for Government supplies nearly all of Claude Desktop's settings per user once that user signs in, so a device profile for a managed fleet only has to establish the connection. Pointing the app at the service takes `bootstrapUrl` with the value `https://<claude-for-government-host>/gateway-api/user/bootstrap`. Hiding the claude.ai sign-in option takes `disableDeploymentModeChooser` with the value `true`. Keeping the app on Claude for Government, on version 4.16336.0 or later, takes `deploymentMode` with the value `3p`. Those keys are all that the profile needs for the app to connect.